**One lookup, two endings: email search in Claude Enterprise member workflows**

Offboarding an employee and responding to a lost device start their Admin API work the same way in a Claude Enterprise (claude.ai) organization. Both resolve an email address to a user `id`, here with the Python SDK:

```python
client = anthropic.Anthropic()

users = client.organization.users.list(email="departing@example.com")
for user in users:
    print(f"{user.id}: {user.email} ({user.role})")
```

The match tolerates variants of the same address, so read the result and confirm that it is the intended person before signing anyone out.

| | Departing employee | Lost or stolen device |
| --- | --- | --- |
| Request | `DELETE /v1/organizations/users/{user_id}` | `POST /v1/organizations/users/{user_id}/sign_out` (beta) |
| Membership | Removed; a seat, if any, returns to the pool | Kept |

For a departure, an empty result has a specific reading when the person had not yet joined: there is no member to delete, so list the invites and withdraw the `pending` one.

For a lost device, the lookup is the second step. Before it, sign the person out of your identity provider or disable their account there; otherwise the device's identity provider session or the person's mailbox lets the holder sign in to Claude again. After the lookup, send the sign-out request. A 503 means sending it again until it returns 200. A 400 may carry `cannot_sign_out_primary_owner`, one of the cases of a person you can't sign out.

The device workflow then continues past the request: check for sign-ins that came after it, confirm the sign-out where it is recorded, and review what the request doesn't end.